A standing directive is an instruction that rides along on every request a Claude app sends, so its own tokens are a recurring cost. When such a directive is added to save money, charge it for that token mass at the real cache-adjusted price, the price that reflects how much of the input is cached. It has to net positive after the charge. One measured directive of 650 characters produced exactly the predicted behavior change and still only tied on cost, since its per-request mass canceled the saving.